To have Claude Code do a sparse checkout of a plugin marketplace repository, give it an array of the directories you want, for example `[".claude-plugin", "plugins"]`. From the command line, `claude plugin marketplace add --sparse` records that array for you. In a `github` or `git` marketplace source object, the array is the `sparsePaths` field. One other field on those types does nothing at all: Claude Code accepts `skipLfs` without acting on it.